**Prefixed commands in `acceptEdits` mode**

In Claude Code's `acceptEdits` permission mode, `mkdir`, `rm`, `rmdir`, `mv`, `cp`, and `sed` stay auto-approved when they carry a prefix of two kinds: a safe environment variable such as `LANG=C` or `NO_COLOR=1`, or a process wrapper such as `timeout`, `nice`, or `nohup`. The paths must still be in scope, meaning inside the working directory or `additionalDirectories`. `touch` is treated more strictly. It can prompt when given anything beyond plain file paths, for example an option, a glob, or a prefix like `timeout 5` or `LANG=C`.